Public scores for a newly released model reveal little about how it will handle a particular scientist's tasks, and new models arrive frequently. A repeatable test made from the tasks that person cares about answers the question within minutes of trying the model, and the person can decide in advance what to do when AI improves. Building such a personal benchmark is taught in Claude Academy's AI Fluency for Scientists, a beta course.